It can look convenient to adjust a self-hosted Claude Managed Agents server on Docker Compose by defining an environment variable and leaving the YAML untouched. The risk is an outage: when the settings file relies on the setting in question, `docker compose up` may fail with the server still stopped. Unless Anthropic's setup instructions call for the variable, make the change to a file-based setting in the settings file, `compose.config.yaml`.